**Q: I'm new to using Claude through Amazon Bedrock in TypeScript. A colleague said message threads came with the big 1.0 release of Anthropic's Bedrock SDK. Is 1.0.0 the version I should look for?**

Your colleague is off by one release. Support for message threads was added in version 1.1.0 of Anthropic's TypeScript Bedrock SDK (`@anthropic-ai/bedrock-sdk`), dated 2026-10-22. Version 1.0.0 came out the day before, on 2026-10-21, and its feature was support for API version 2026-10-21. For message threads, the release to look for is 1.1.0, so update the package if your installed version is 1.0.0 or older.